**Decision guide: which IP Legal skill fits the request?**

The IP Legal plugin in the Claude marketplace divides intellectual property (IP) work among named skills. The situations below each point to one of four of them.

**The plugin is newly installed, and the practice profile is absent or still holds placeholders.** Choose `cold-start-interview`. The practice profile is the written description of your IP practice, and this skill produces it by interviewing you. Re-onboarding is another occasion for running it.

**A colleague proposes a new mark or asks whether a mark is available.** Choose `clearance`. It makes a first pass at trademark clearance through a knockout check plus a similar-marks check. Expect a flag list; the skill does not give a clearance opinion.

**A product, process or feature is being evaluated for blocking patents.** Choose `fto-triage`, short for freedom-to-operate triage. What comes back is a structured first look at patents that could block the work, and it should not be treated as an FTO opinion.

**You want to assert your rights against an infringer.** Choose `cease-desist` in send mode. It drafts a cease-and-desist letter, a demand letter calibrated to your enforcement posture.

**A cease-and-desist letter has arrived addressed to you.** The skill is again `cease-desist`, this time in receive mode, which triages the letter you received.